**Worked example: reviewing one acquisition with CREparser Deal Review**

Suppose an analyst is reviewing the purchase of a commercial building and uses CREparser Deal Review, a connector from the Claude marketplace. The deal folder holds a rent roll in Excel, a T12 operating statement as a PDF, the offering memorandum, the leases, a loan agreement, an appraisal and a letter of intent for one tenant. The connector reads rent rolls and T12s in PDF, Excel or CSV, so both of those files are in formats it takes. The checks below follow the capabilities described in its listing.

1. **Rent roll.** Each unit on the rent roll is tied out against its lease.
2. **T12.** The statement's totals and its NOI (net operating income) are checked month by month.
3. **Offering memorandum.** Its claims are tested against the property's own documents.
4. **Loan agreement.** The loan's terms, reserves and deadlines are abstracted, meaning pulled out into a summary.
5. **Appraisal.** The connector abstracts it and tests the arithmetic behind the valuation.
6. **Letter of intent.** It is compared with the lease that was actually signed. A term sheet can be compared with the signed lease in the same way.

The analyst then goes through the results and approves or flags each item. To finish, the analyst exports a PDF report, a spreadsheet or the highlighted source.